# Practice problems: configuring the model of a Claude Managed Agents agent

These problems concern agent creation in Claude Managed Agents (beta). The `model` field accepts either a model ID string or an object with `id` plus optional settings.

**Problem 1.** Write two `model` values that run `claude-opus-5-6` at high effort.

*Answer.* `{"id": "claude-opus-5-6", "effort": "high"}` uses a level string, and `{"id": "claude-opus-5-6", "effort": {"type": "high"}}` uses the object form. The five level strings are `low`, `medium`, `high`, `xhigh` and `max`.

**Problem 2.** A developer wants fast mode. What is the setting, and what two things should be checked first?

*Answer.* Set `speed` in the object, as in `{"id": "claude-opus-5-5", "speed": "fast"}`. The model has to support fast mode on Claude Managed Agents, and the developer should expect premium pricing.

**Problem 3.** What does this Python SDK code configure, and where does the printed value come from?

```python
agent = client.beta.agents.create(
    name="Geo-pinned assistant",
    model={"id": "claude-opus-5-6", "inference_geo": "us"},
    system="You are a helpful assistant.",
)
print(agent.model.inference_geo)
```

*Answer.* It pins the agent to US inference. The response returns the pin inside the agent's `model` object, which is what `agent.model.inference_geo` reads.

**Problem 4.** An agent has no `inference_geo`. The workspace's default inference geo changes a week after the agent was created. Which default do later model requests use?

*Answer.* The new one. An unpinned agent's requests each follow the workspace default at the time they are served.

**Problem 5.** Name the valid `inference_geo` values, the result on a model without support for it, and the field's name in other SDKs.

*Answer.* The values are `"us"` and `"global"`. An unsupported model returns a 400 error. The name is `inferenceGeo` in Java and PHP, and `InferenceGeo` in C# and Go.